**Who can reach whom: support tiers for Claude and the Console**

Anthropic's support for Claude and Console accounts has three layers: help documentation, an AI support bot called Fin, and a human Product Support team. How many of those layers a person can reach depends on their plan and on their role in an organization.

All three layers are open to Pro, Max and Ultra subscribers, to owners of Team and Enterprise plans, and to Console Admins. For these users, the Product Support team answers through the support messenger.

Free Claude users get the first two layers, the documentation and Fin. They also get one further service: help deleting an account in cases where self-serve deletion is unavailable.

Members of an organization sit in between. A Team plan member who is not an owner, or a Console organization member who is not an Admin, talks to Fin and has no direct line to a human specialist. When Fin cannot resolve the problem, the account's Primary Owner, Owner or Console Admin contacts the team on that member's behalf.

Enterprise plans add a role called the support contact. A Primary Owner or Owner can designate members as support contacts, which lets them reach human support without holding an Owner role; they see an option to wait for a human while chatting with Fin. By default, Admins and Owners keep human support access. Everyone else is served by Fin, with a Primary Owner, Owner or support contact escalating for them.

On every tier, support happens in writing, through the messenger and email. Phone, video and live chat support are not offered. Enterprise customers who need a live working session can arrange it through their Anthropic account team.